**Q: Set `OTEL_LOG_TOOL_CONTENT`. Getting tool results on Claude Code spans, no inputs. Why?**

Inputs and results have separate gates. Under Claude Code's detailed beta tracing, the `claude_code.tool` span records the call's serialized input in `tool_input`, which requires `OTEL_LOG_TOOL_DETAILS`. The call's result goes in `new_context`, which requires `OTEL_LOG_TOOL_CONTENT`. To get both, set both:

```bash
export OTEL_LOG_TOOL_DETAILS=1
export OTEL_LOG_TOOL_CONTENT=1
```

Neither attribute appears unless detailed beta tracing is active through `ENABLE_BETA_TRACING_DETAILED=1` and `BETA_TRACING_ENDPOINT`, which is meant for debugging rather than production. Both attributes sit outside the stable span schema and are truncated at the content limit, 60 KB by default. The result is absent for the Code Mode tools `REPL` and `Poll`.